**How do I know what a Claude skill does before I switch it on, and can I change one that already exists?**

Open its preview. Anthropic announced new skill previews on December 18, 2025, and they show a skill's full contents so that you can understand exactly what it does before enabling it. A skill is a repeatable workflow taught to Claude, so the preview is your chance to read that workflow first. As for changes, Claude can help you edit existing skills as well as help you build new ones.